Sofia thinks that a Maintainer was wrong to reject her change to a Model Context Protocol (MCP) tool, and the rejection blocks her work. Arguing again with the same person has gone nowhere.

MCP's escalation rules cover disagreement with a decision-maker. A disagreement with a Maintainer decision, with a WG Lead (working group lead) or with an IG Facilitator (interest group facilitator) goes first to a Core Maintainer and second to a Lead Maintainer. The response time is 7 business days. Sofia should bring her case to a Core Maintainer, one of the project-wide technical leaders, with a clear ask.

A different path applies when Core Maintainers disagree among themselves. That disagreement goes to a Lead Maintainer, the holder of the founding role. It has no second escalation, and its response time is 10 business days.